The Prompting best practices guide from Anthropic is relevant to output quality in Claude's OpenAI SDK compatibility layer, the feature that lets OpenAI SDK code test the Claude API. A prompt that has been adjusted extensively is likely to be well tuned to OpenAI specifically. Consider using the guide to rework such a prompt for Claude.